On her Windows workstation, Ingrid avoided sending a Claude Code conversation to the background while work was still in flight, because that work didn't come along. Reopening a stopped session also gave her a blank screen for several seconds.

Claude Code v2.1.195 addressed both symptoms in agent view, the research-preview screen for background sessions that opens with `claude agents`. In-flight background work began carrying over when you background a session on Windows too. Attaching to a stopped session, which means entering its full conversation, switched immediately instead of showing a blank screen for up to five seconds. The release also changed the supervisor, which starts and restarts session processes: one that couldn't accept connections began exiting and releasing its lock on its own. Ingrid gets all three fixes by updating to v2.1.195 or later.